**Decision Guide: Team Chat API or Chatbot API for a Zoom Integration**

The Zoom Plugin in Anthropic's knowledge-work-plugins repository (`partner-built/zoom-plugin`) includes, in its team-chat skill, an API Selection Guide. That guide presents the Team Chat API and the Chatbot API as two distinct options for Zoom Team Chat and asks for the choice to be made before building starts. The questions below follow its recommendations.

*Does the message need interactive parts?* Rich cards, buttons, forms and dropdowns exist only in the Chatbot API. The Team Chat API has none of them.

*Must the app react to what people do?* Slash commands, webhooks, button click handling and form submissions are likewise supported by the Chatbot API alone. A bot that answers a command such as `/weather` therefore belongs on the Chatbot API.

*Is a language model involved?* For integrating LLMs such as Claude or GPT, the guide recommends the Chatbot API. It makes the same recommendation for interactive chatbots in general and for scheduled notifications.

*Is it simple text that should come from a particular person?* The guide then points to the Team Chat API, provided that interactive components such as buttons and forms are not needed. It suits plain messages sent programmatically, notifications from scripts or CI/CD pipelines, and automated messages that should appear as sent by a specific user.

Two of the guide's own examples show the split. "Build #123 completed successfully" is a user message on the Team Chat API, while an expense report with `[Approve] [Reject]` buttons is a Chatbot API message.